**Q: I figured compaction errors could only come from `/v1/messages`. Do I need to handle them when counting tokens too?**

You do. Compaction summarizes a conversation into a `compaction` block that later requests send first in `messages`. The Claude API's beta `POST /v1/messages/count_tokens` endpoint accepts and ignores the `compaction` parameter, but it can still return seven compaction error codes in `error.details.error_code`. Six have HTTP status 400:

- `compaction_block_ambiguous`
- `compaction_block_misplaced`
- `compaction_content_mismatch`
- `compaction_nothing_to_summarize`
- `compaction_signature_invalid`
- `compaction_tool_changes_mismatch`

The seventh, `compaction_unavailable`, comes with HTTP status 529. General HTTP errors are possible on this endpoint as well.